**December 14, 2026: the closing date for standalone Claude Design**

December 14, 2026 was announced as the date by which standalone Claude Design (claude.ai/design) closes. Claude Code began telling its users about this deadline on October 16, 2026, with the 2.1.302 release. The warning was placed in two slash commands, so it appeared with `/design-login` and with `/design-sync`.